# OAuth discovery fails against multi-tenant Microsoft Entra ID endpoints

Microsoft Entra ID's multi-tenant endpoints, `common` and `organizations`, publish an issuer that names a `{tenantid}` template, so it does not match the URL the metadata was requested for. Some providers do this on purpose. The MCP Inspector, when it authorizes against a remote MCP server, applies the rule from RFC 8414 §3.3 that the metadata's `issuer` field and the URL it was fetched for must be equal. Metadata that breaks the rule ends discovery, and the Inspector reports `Issuer mismatch in authorization server metadata`.